**Q: My understanding is that Claude pauses for my approval after building the judge in the Claude Code Migration Kit, before Step 1 begins. Correct?**

Correct. At the end of `prompts/00b-judge-setup.md`, Claude stops and shows you the harness, the counts of portable and internal-bound tests, the adversarial reviewers' findings, and both validation runs: the clean pass on the original code and every caught mutation. Nothing in Step 1 starts until you sign off that the judge is real.

The harness stays in use afterward. Step 6 runs it to call the migration done, so the prompt says to keep it under version control and keep it running until the end.